When a meeting participant marks an AI Companion answer as good or bad, a Windows app using the Zoom Meeting SDK can pass that rating along. The partner-built Zoom plugin's example names two values for it: `MeetingAICompanionQueryFeedbackType_Good` for a positive rating and `MeetingAICompanionQueryFeedbackType_Bad` for a negative one. The chosen value goes to the same `IMeetingAICompanionQueryItem` that carried the answer, through its `Feedback()` method.

```cpp
pQueryItem->Feedback(MeetingAICompanionQueryFeedbackType_Good);
// or
pQueryItem->Feedback(MeetingAICompanionQueryFeedbackType_Bad);
```